Troubleshooting: Inference hooks stop checking after large uploads

**Symptom.** A Claude Enterprise organization uses Inference hooks, the feature that holds prompts and tool calls until the organization's AI security server (its HTTPS verdict endpoint) answers allow or deny. The organization also uses file checks, the beta part of Inference hooks that checks uploaded files. After users upload several large files, prompts and files start failing or going uninspected.

**Likely cause.** The circuit breaker, which stops enforcement after sustained failures attributable to the server, has tripped. Failed file checks count toward the same breaker as failed prompt and tool call checks, and a trip stops checks of every kind. An HTTP `413` from the server is a failure, so with **Send file content** on, a server that refuses large request bodies can trip the breaker through repeated large uploads. The server is then no longer contacted, and the **Failure handling** setting decides what happens to each inspected request.

**Confirm it.** Administrators are notified in the claude.ai notification center. If the Compliance API is enabled for the organization, the Activity Feed records one `inference_hooks_circuit_breaker_tripped` activity for the trip.

**Fix.** Make the server accept the full request size. If it can't, lower **Largest file size (MB)** so that file frames stay under what it accepts. Then turn **Enforce verdicts** back on. Changing any Inference hooks setting after a trip ends automatic recovery, so lowering the size limit makes this manual reset necessary.

**Prevention.** Building the server takes more than implementing request and verdict schemas and checking signatures. Operational semantics, including how failures feed the breaker, belong in the integration too.